A team that moves agent work onto its own machines should not expect Anthropic's pre-installed languages, databases and utilities to follow. In Claude Managed Agents (beta), that ready-to-use software and the specifications that go with it describe an isolated Linux container on Anthropic-managed infrastructure, which is what a `cloud` environment supplies. On the team's infrastructure, the agent has only what the team's worker offers, an arrangement known as a self-hosted sandbox.